**How does a lead agent list itself as a delegate when it has no ID until it's created?**

It doesn't need its own ID. In Claude Managed Agents (beta), the `subagents.predefined_agents` list of a `multiagent_20261001` block accepts two forms in the same list. Another agent is referenced by its agent ID, such as `worker.id` from an earlier `client.beta.agents.create` call. A copy of the lead is written as the object `{"type": "self"}`. This Python fragment of the lead's `multiagent` value mixes them:

```python
"subagents": {"type": "enabled",
              "predefined_agents": [worker.id, {"type": "self"}],
              "inline_agents": {"type": "disabled"}}
```

An ID entry is only a reference, so that agent runs on its own `model`, `system` and `tools`. A `self` copy has the lead's model, system prompt and tools, minus the ability to delegate further.